Finance work that calls for decks, financial models, or research on a company or a market is what one Claude Marketplace listing offers to cover. That listing belongs to Rogo, a finance research platform powered by Claude. It claims the platform can generate decks and financial models of institutional grade and can also conduct company and market research.